A release manager, Adaeze, is writing deployment notes. Her team refers to a skill's version as `latest`, and she wants to record exactly which version that word points to. She also needs to know whether her script must handle an empty answer.

The Anthropic Terraform provider, in public beta, exposes this through its `anthropic_beta_skill` data source. The read-only String attribute `latest_version_id` is the ID of the newest Skill Version, and that newest version is what `latest` references resolve to. The attribute is always set, because a Skill holds at least one version, so her script has no versionless case to cover.

```hcl
data "anthropic_beta_skill" "release" {
  skill_id = var.skill_id
}

output "newest_version" {
  value = data.anthropic_beta_skill.release.latest_version_id
}
```

Adaeze copies the output's value into her notes as the version that `latest` means.